**`POST /v1/organizations/workspaces` (Create Workspace)**

`POST /v1/organizations/workspaces` is the Claude API's Create Workspace endpoint. A call to it adds a new Workspace to the organization, and the response is a Workspace object describing what was created. The endpoint accepts an `anthropic-version` header, which is an optional string. Settings for the new Workspace, such as its `name`, go in the JSON request body.

```bash
curl https://api.anthropic.com/v1/organizations/workspaces \
    -H 'Content-Type: application/json' \
    -H 'anthropic-version: 2026-10-21' \
    -H "Authorization: Bearer $ANTHROPIC_API_KEY" \
    -d '{"name": "Workspace Name"}'
```